Starting a TLS gateway under the docker compute driver on NVIDIA OpenShell 0.1.2 took three settings that the upstream example `deploy/docker/gateway.toml` left unmentioned. Without them, startup stopped with this error:

```
gateway TLS requires guest_tls_ca, guest_tls_cert, and guest_tls_key in [openshell.gateway] when using the docker compute driver
```

The openshell-policy project in Anthropic's claude-quickstarts repository asked OpenShell's maintainers for two changes: have the preflight check flag the absent keys, and add them to the docker example. In the meantime its own `stack/openshell/gateway.toml` supplies `guest_tls_ca`, `guest_tls_cert` and `guest_tls_key`.